`claude doctor` produces an automated diagnostic report for Claude Code. It suits the situation where `claude --version` works but something else is wrong, for instance an install or login problem that the usual troubleshooting steps haven't resolved. Run it from your shell to get the report:

```bash
claude doctor
```